A client that stays connected, or one that talks to a local MCP server over stdio, can keep a single long-lived request open and let the server send events down it as notifications. Among the three delivery modes of the MCP Events extension (Beta), which are poll, push and webhook, this one is push, and the request that the client holds open is `events/stream`.